**Q: Am I right that the fix feature in the Vanta plugin for Claude opens a pull request automatically the moment it finds a failing test?**

Not quite. The skill is called Fix Test, and it opens a pull request when you are ready. Its work is writing targeted infrastructure-as-code (IaC) remediation against your local code, aimed at a failing Vanta compliance test. The pull request comes after that, at your go-ahead. An example request from the Vanta plugin's listing is "Draft a PR to fix my infrastructure misconfigurations within this repo". Deciding which failures come first belongs to the plugin's other skill, List Tests, which prioritizes them by framework, cloud provider, or status.